`requires_action` is a session state that restricts which events can accompany a message in Claude Managed Agents (beta, header `managed-agents-2026-04-01`) when the session has async tools. While the session is in that state, a request that holds a `user.message` event together with `user.interrupt` or `user.define_outcome` is rejected with a 400. The interrupt belongs in a request of its own. For an outcome, answer the calls first and define it afterward.